**Q: We're only hiring one person in a new country. Even so, the employment-legal international-expansion skill expects us to engage local lawyers, doesn't it?**

It does. The international-expansion skill in the employment-legal plugin of Anthropic's claude-for-legal repository states that it is not a substitute for outside counsel engagement: "every new country requires local counsel, no exceptions." It offers no carve-out for a small headcount.

Step 3 of its workflow marks outside counsel as "required — do not skip". The skill's contribution is the briefing request that serves as the agenda for the engagement, to be sent at the start instead of piecemeal. Even for a jurisdiction the team has asked about before, it says to send the briefing again as a currency check. The tracker records engagement in the true/false field `outside_counsel_engaged`.